An HR software team counts the documents Claude wrote in one long claude.ai chat and gets nine. The recruiter who ran the chat remembers two: a job posting and an interview guide, each reworked several times.

Both numbers can be right. An artifact, a versioned document the assistant generates or updates, can be revised over several assistant turns in the same chat. In the Compliance API's Get chat messages response, every revision shows up with a new `version_id` while the artifact's `id` stays the same. Counting entries counts revisions; grouping by `id` counts documents. In plain Python, with the response parsed into `chat`:

```python
versions = {}
for msg in chat["chat_messages"]:
    for a in msg.get("artifacts") or []:
        versions.setdefault(a["id"], []).append(a["version_id"])
```

`len(versions)` gives the document count, and each list holds one document's revisions. The data is available to Claude Enterprise organizations using a Compliance Access Key with `read:compliance_user_data`.